**Turned on async tools for a scheduled deployment, and runs now fail with `session_creation_rejected_error`. Will it pause itself eventually?**

No, it keeps going. In Claude Managed Agents (beta), when a scheduled deployment runs its sessions with async tools and the session for a given run can't use them, that run fails with `session_creation_rejected_error`, and the deployment is not paused. If the failures continue, update the deployment to switch async tools off by setting `async_tools` to `{"type": "disabled"}`. In the Python SDK:

```python
client.beta.deployments.update(
    deployment.id,
    async_tools={"type": "disabled"},
)
```

Don't send `null` for this field, since that returns a 400 error. The new value takes effect from the next run.